Survey answers from a coworking space pile up as free text, and a Python developer wants to place similar comments near each other. His first step is turning each comment into a list of numbers, and he needs to know how many numbers to expect.

Those lists are embeddings. Anthropic has no embedding model, and Claude Platform's embeddings guide shows how to get them from Voyage AI with the `voyageai` Python package:

```python
import voyageai

vo = voyageai.Client()

texts = ["The meeting rooms are too cold", "More standing desks, please"]

result = vo.embed(texts, model="voyage-4", input_type="document")
print(result.embeddings[0])
print(result.embeddings[1])
```

Here `texts` is a list of strings, and the client takes its key from `VOYAGE_API_KEY`. `result.embeddings` holds one vector per input, so two comments yield two vectors. With `voyage-4`, each vector has 1024 floating-point numbers by default. A model API key from MongoDB Atlas needs package version 0.3.7 or later.